Writing regression tests before making any changes is the order that one Claude Code plugin follows when it fixes an issue in an AI agent. The tests come before the edit, as the plugin's Claude marketplace listing describes it. A user can try the prompt "fix this agent issue" for this kind of work. The tests-first fix workflow belongs to MLflow Skills, which runs with MLflow 3.8+.